**Q: What can I actually do with the workspaces attached to a federation rule through the Claude API?**

The Claude API's beta organization endpoints give you three operations for federation rule workspaces. Add Federation Rule Workspace is a `POST` to `/v1/organizations/federation_rules/{federation_rule_id}/workspaces`. List Federation Rule Workspaces is a `GET` on that same path. Remove Federation Rule Workspace is a `DELETE` on `/v1/organizations/federation_rules/{federation_rule_id}/workspaces/{workspace_id}`, the only one of the three whose path also names a specific workspace.

All three share one authentication requirement: an OAuth access token carrying the `org:admin` scope. Admin API keys are not accepted for adding, listing or removing.